The cancellation trigger for an open connector review request is a change to the OAuth app that starts a review of that app. This rule is part of sign-up from your connector, a beta feature in which Claude offers **Continue with Claude** to people who add your connector, and the app is the one that your live server uses, not your test app. The condition is specific: it concerns changes that start a review. You request the connector review again after the app's review ends.